**Q: Which Claude models can do schema-constrained output? We're still on Opus 4.6, and I assumed only the 5.x generation had it.**

Claude Opus 4.6 is covered. Structured outputs, which hold Claude API responses or tool inputs to a JSON schema, are supported on these models:

- Claude Fable 5, 5.1 and 5.2
- Claude Mythos 5, 5.1 and 5.2
- Claude Opus 5.6, 5.5, 5 and 4.8
- Claude Sonnet 5.6, 5.5 and 5
- Claude Haiku 5.5 and 4.5

The earlier models Claude Opus 4.7, Claude Opus 4.6, Claude Sonnet 4.6 and Claude Opus 4.5 support them too. One exception applies: in a CMEK organization, structured outputs are not available for Claude Fable or Claude Mythos models.